Getting from a loaded web page to a joined full-page Zoom meeting involves nested callbacks. Joining with `ZoomMtg.join()` happens in the `success` callback of `ZoomMtg.init()`, which itself runs in the callback of `ZoomMtg.i18n.onLoad()`. Before any of that come `ZoomMtg.checkSystemRequirements()` for browser compatibility, an optional step that sets the CDN path, `ZoomMtg.preLoadWasm()` and `ZoomMtg.prepareWebSDK()` for the WebAssembly modules, and `ZoomMtg.i18n.load('en-US')` for language resources. The Zoom plugin gives this sequence as the initialization flow for Client View in the Zoom Meeting SDK for Web.